Receiving every upstream event at least once, even across a disconnect or restart, depends on two things in the Beta MCP Events extension (`io.modelcontextprotocol/events`). First, the system where events originate has to be durable. Second, the client has to pick up again from the most recent position it was handed. That position is called a cursor. Its meaning is defined by the MCP server, and the client treats it as an opaque value to keep and send back, with nothing inside for the client to interpret.